A backend engineer asks the lead agent to rank three chipmakers. It hands the work to analysts and then goes quiet for good. In Anthropic's Research Desk workshop, built on Claude Managed Agents, the head of research depends on the orchestrator, a watcher inside the app's server that answers its tool calls.

He should confirm two things. First, TODO(workshop-7) in `src/lib/orchestrator.ts` must be implemented. That stub handles `agent.custom_tool_use` for `dispatch_analysts`, runs the analysts and returns the compiled scorecards as a `user.custom_tool_result`. Until the result is sent, the head's session sits idle at `requires_action`. Second, the dev server must have stayed up, since the watcher runs in its process.

If the server went down, he restarts `npm run dev`. A restart re-checks for unanswered dispatches.